Lorikeet's Claude marketplace listing names tools for articles, scrapers and phone numbers, plus two others:

```
list_articles
get_article
list_scrapers
get_scraper
list_phone_numbers
search_available_phone_numbers
whoami
get_brand
```

The first four concern articles and scrapers, and the next two concern phone numbers. `whoami` and `get_brand` are the first two entries in the plugin's tool list on claude.com.